A developer of a coding assistant postponed a plugin refresh to protect the prompt cache. No MCP servers were listed as changing, and she wants to know what else the refresh would alter in the agent's tools.

In the TypeScript Agent SDK, a reload held with `reloadPlugins({ holdOnCacheImpact: true })` (Agent SDK v0.3.268 or later) returns `held: true` and a `cache_impact` object. Its `lsp_tool_change` says whether applying the reload would add or remove the LSP tool. The value is `"adds"`, `"may-add"`, `"removes"` or `"may-remove"`, or `null` when it would do neither.

```typescript
const result = await q.reloadPlugins({ holdOnCacheImpact: true }); // q is the Query
console.log(result.cache_impact?.lsp_tool_change);
```

The `may-` forms mean the check couldn't fully see the pending plugin set, so she words those cases as possible changes. A Claude Code executable older than v2.1.268 ignores the option and applies the reload.